**Why isn't my C# Bedrock client picking up the region from my AWS config file?**

*I'm using `Anthropic.Bedrock` 0.14.1 to reach Claude on Amazon Bedrock's `bedrock-runtime` endpoint. My region is in the AWS configuration file, but the SDK seems to ignore it. Did I install the wrong version?*

You have the right version, and this is a limitation of it. `Anthropic.Bedrock` 0.14.1 can't use the region from your AWS configuration file, so set the `AWS_REGION` environment variable. The install command for the Anthropic C# SDK on this endpoint is:

```bash
dotnet add package Anthropic.Bedrock --version 0.14.1
```

Check one more thing in the project: if it also references the `Anthropic` package, keep that package below version 13.